Minutes after the back end renews a hotel's token, the hotel's sandboxed review-response agent gets a `401`, although the token it holds hasn't reached its expiry time. The developer suspects a broken link with the hotel.

This is expected under Linked billing, in the Claude Platform OAuth beta. Refreshing a customer's OAuth access token retires the earlier one within a few minutes, and a Claude API request that still uses it is answered with `401`. The client can respond by reading the sandbox's credentials file again, where the new token has been written, and sending the request with that token. Anthropic's TypeScript and C# SDKs, used on their own, are the exception: that one request fails, and it has to be sent once more so that it uses the new token.